**Can I just paste my localhost URL into Claude as a custom connector? The browser and the MCP server are on the same laptop.**

That won't work, because Claude reaches your MCP server from Anthropic's infrastructure. A server running on your machine needs a public URL. Expose it with a tunnel such as Cloudflare Tunnel or `ngrok`, then add the tunnel's URL to Claude as the custom connector. This is also the recommended pattern for iterating on MCP Apps.

A tunnel exposes your local server to the public internet. Keep authentication enabled on the server the whole time you're tunneling, and shut the tunnel down when you're done testing.